# Worked example: adapting a batch request from an API key to AWS credentials

A team creates Message Batches, groups of Messages API requests submitted in one call, against the Claude API and wants to send the same request to Claude Platform on AWS. On the Claude API, one line handles authentication:

```bash
-H "Authorization: Bearer $ANTHROPIC_API_KEY"
```

**Step 1: replace the key with a signature.** Claude Platform on AWS uses AWS SigV4, the AWS request-signing scheme, so that line goes away and three take its place:

```bash
--aws-sigv4 "aws:amz:$AWS_REGION:aws-external-anthropic" \
--user "$AWS_ACCESS_KEY_ID:$AWS_SECRET_ACCESS_KEY" \
-H "x-amz-security-token: $AWS_SESSION_TOKEN"
```

The first line tells curl to sign for the region and for `aws-external-anthropic`. The second supplies the access key ID and secret, joined by a colon. The third carries the session token.

**Step 2: name the workspace.** On AWS the workspace is stated in a header, `anthropic-workspace-id`, with the value of `$ANTHROPIC_AWS_WORKSPACE_ID`.

**Step 3: assemble the call.** With the batch entries abbreviated as `[...]`, the pattern is:

```bash
curl https://aws-external-anthropic.$AWS_REGION.api.aws/v1/messages/batches \
    -H 'Content-Type: application/json' \
    -H 'anthropic-version: 2026-10-21' \
    --aws-sigv4 "aws:amz:$AWS_REGION:aws-external-anthropic" \
    --user "$AWS_ACCESS_KEY_ID:$AWS_SECRET_ACCESS_KEY" \
    -H "x-amz-security-token: $AWS_SESSION_TOKEN" \
    -H "anthropic-workspace-id: $ANTHROPIC_AWS_WORKSPACE_ID" \
    -d '{"requests": [...]}'
```

Five environment variables feed the command: `AWS_REGION`, `AWS_ACCESS_KEY_ID`, `AWS_SECRET_ACCESS_KEY`, `AWS_SESSION_TOKEN` and `ANTHROPIC_AWS_WORKSPACE_ID`. The region appears twice, once in the hostname and once in the `--aws-sigv4` string. Each entry that replaces `[...]` needs a `custom_id` and a `params` object with Messages API parameters such as `"model": "claude-opus-5-5"`.